**Mounted identity token: not for a customer's sandbox**

A mounted identity token must be kept out of any sandbox where an agent works for a Linked billing customer, and so must access to a cloud metadata server. Withholding both stops the sandbox from getting a JWT that matches your app's client authentication or one of your federation rules. Code holding such a JWT could authenticate as your app or as one of your service accounts. The rule applies to Linked billing under Claude Platform OAuth, which is a Beta Service.